**`items.initial_events` in `anthropic_beta_deployments`**

`items.initial_events` is a read-only list attribute of the `anthropic_beta_deployments` data source in the Anthropic Terraform provider (`anthropics/anthropic`), which is in public beta. For each deployment returned in `items`, it holds the events sent to each session immediately after creation. An entry in the list has three nested attributes, all read-only: `system_message`, `user_define_outcome` and `user_message`.

```text
items.initial_events.system_message
items.initial_events.user_define_outcome
items.initial_events.user_message
```